Claude Platform on AWS and Claude Models on Google Cloud (Anthropic managed) each have an Anthropic organization behind them. If such an organization, or any other of your Anthropic organizations, already uses the cloud account that you want to link in the Verification Portal, contact your account team before linking. That advice extends to an AWS GovCloud (US) account and to the standard account associated with it.